A laundry pickup service validates every infrastructure change the same way: ask Claude for today's driver routes, and if an answer comes back, close the ticket. After a certificate swap whose logs nobody read, the answer comes back fine.

That proves little while replacing the setup-created certificate authority (CA) of a Claude Enterprise MCP tunnel. If setup failed, the proxy goes on serving its current certificate until that expires, and the daily renewal stays silent until 30 days before that date. Correct any setup error and run setup again before continuing.

Next, check that the stored CA signed the stored server certificate. On Docker Compose:

```bash
sudo openssl verify -no-CApath -no-CAstore -CAfile data/ca.crt data/tls.crt
```

Helm runs the same check on `ca.crt` and `tls.crt` from the `mcp-tunnel` Secret. Continue only if it prints `OK`. With any other output, revoke nothing.